# Decision guide: troubleshooting the Zoom Video SDK Linux session-join bot

The Zoom plugin, a partner-built plugin in Anthropic's knowledge-work-plugins repository, documents four common problems in its Video SDK session-join example for Linux. Start from the symptom you see.

**Do SDK callbacks never fire?** Callbacks are the methods, such as `onSessionJoin`, that the SDK calls when an event happens. Look at how the program waits. A `while/sleep` loop does not dispatch Zoom Video SDK events, and the example states that a GLib main loop must be used instead:

```cpp
g_loop = g_main_loop_new(NULL, FALSE);
g_main_loop_run(g_loop);
```

**Does the bot report "Failed to join session"?** The example names four causes, which involve the JWT (the signed token needed to join) or the credentials behind it:

1. The JWT token is invalid.
2. The session name differs from the token's `tpc` claim.
3. The SDK credentials are wrong.
4. The token has expired.

Its remedy is to verify the JWT payload and regenerate the token.

**Is the error "Auth failed"?** Go to the code that generates the JWT and check the `SDK_KEY` and `SDK_SECRET` values used there.

**Is there no audio on a headless Linux machine?** The example recommends a virtual audio speaker, assigned on the session context:

```cpp
session_context.virtualAudioSpeaker = new VirtualSpeaker();
```

This line works only if you have implemented a `VirtualSpeaker` class. For that reason the example's `main.cpp` leaves it commented out.

Two of the four symptoms lead to token generation. The other two, silent callbacks and missing audio, are fixed in the C++ program.